The `_handle_api_error` helper in the Python MCP server guide of Anthropic's mcp-builder skill has two branches beyond HTTP status errors. For an `httpx.TimeoutException` it returns "Error: Request timed out. Please try again." For any other exception it returns "Error: Unexpected error occurred:" followed by the name of the exception's type. The function's final lines, where `e` is the exception passed in, are:

```python
    elif isinstance(e, httpx.TimeoutException):
        return "Error: Request timed out. Please try again."
    return f"Error: Unexpected error occurred: {type(e).__name__}"
```